# Worked Example: Adding an Item with roadmap-update

This hypothetical case applies the roadmap-update skill from Anthropic's product-management plugin. The skill is invoked as follows, with a description of the update as the argument:

```
/roadmap-update $ARGUMENTS
```

A product manager asks to add a reporting dashboard and rank it above a search redesign that the sales team has been expecting.

**What Claude is told to ask.** Because this is a reprioritization, the skill has Claude ask what changed, since priority shifts should be driven by new information and not by whim. The manager says customer interviews showed strong demand for reporting. Because it is also an addition, Claude is to ask "What comes off?" or what moves, as the skill treats roadmaps as zero-sum against capacity. The manager moves the search redesign back.

**What Claude is told to surface.** The dashboard needs work from the data team. The skill calls dependencies the biggest risk to roadmaps and asks for them to be surfaced explicitly, so this one is written into the roadmap.

**How the change is communicated.** The skill's five steps produce this outline:

1. Acknowledge the change: the dashboard moves ahead of the search redesign because of customer demand.
2. Explain the reason: the interviews are the new information.
3. Show the tradeoff: the search redesign is deprioritized.
4. Show the new plan: the updated roadmap is attached.
5. Acknowledge impact: sales will wait longer for the redesign.

The sales team is told directly, because the skill says stakeholders who expected a deprioritized item need to hear it that way.